**Is it safe to edit a shared environment while colleagues have sessions open?**

Three teams use one Claude Managed Agents environment. I need to change its config, and I'm nervous about breaking someone's work mid-task.

**Answer:** Their open sessions won't see the edit. You update a Managed Agents environment, the configuration template that containers are created from, with `POST /v1/environments/{id}`. The change applies only to new containers, while existing sessions keep the config they originally had. The same rule matters if your edit is a tightening, such as switching `networking` from `unrestricted` to `limited`: sessions that already exist stay on the earlier setting. Tell the other teams anyway, since new containers from this environment will use the updated config.